**I have a weekly scheduled task in Claude Desktop, and our admin says the default model is changing to a pricier one. Will my task start using it? How do I stop that?**

It might. In Claude Desktop on third-party (3P), a scheduled task saved with **Default model** can use the new default from its next run, and that can cost more. To hold the task on one model, pick that model in the task itself.

In the Claude tab, a task saved with **Default model** follows your own model choice unless your administrator set `alwaysStartWithDefaultModel` to `true`, which starts new work on the default model and not on your last choice. So if that setting isn't `true` and the default change doesn't replace your choice, the task keeps its model.